**Troubleshooting: Claude won't transfer files through a connector**

This entry covers file transfers with connectors, the beta feature with which Claude sends files to connected apps and saves files from them. It is rolling out gradually on Pro, Max, and Ultra, and needs an owner to turn it on for Team and Enterprise.

**Symptom: Claude can neither send nor save.** Update the Claude app or Claude Code to the latest version, then start a new chat or session. Some chats, many older ones among them, cannot send or save files.

**Symptom: the failure happens in Claude Code.** Check how you signed in. File transfers need your Claude account and don't work with an API key or through a cloud provider. Next, confirm that none of these is set, since any one of them turns file transfers off in Claude Code:

```
DISABLE_TELEMETRY
DO_NOT_TRACK
CLAUDE_CODE_DISABLE_NONESSENTIAL_TRAFFIC
```

**Symptom: Claude says the connector is custom or can't be confirmed.** Transfers require an app listed in the connectors directory with file support added by its developer. A custom connector or an MCP server you added yourself won't work. Remove the connector and add it again from the directory, or ask an Owner or Primary Owner in your organization to do it.

**Symptom: a connector in a Team or Enterprise organization can't receive files.** The remedy is again to remove it and add it back from the connectors directory. Afterward, check who has access to the connector, because removing it can reset that.